Farah, a robotics researcher, connects from Claude Desktop to a Linux lab machine over SSH. She had MCP servers (Model Context Protocol tool servers) defined in `claude_desktop_config.json` and wanted to know where they run, because her sessions use the app's built-in SSH library while a colleague's use OpenSSH.

Claude Desktop v5.11492.0 (2026-11-12) made the two alike. It changed SSH sessions on the built-in SSH library, including those with `sshTransport` (beta) set to `builtin`. On Mac and Linux hosts, MCP servers from `claude_desktop_config.json` run under Claude Code on the host, as they do over OpenSSH.

Two consequences matter to Farah. The servers follow the host's MCP rules, so the lab machine's rules are the ones to check when a server doesn't behave as expected. They also stop with the session.